A small-business owner can open a carousel and find stock landscape graphics in 3 of 4 designs even though Canva reported `status: success` and returned a `result.design.id`. Catching this takes a look at the rendered output. Each design gets exported as a permanent PNG, using `POST /exports` or the `export-design` MCP tool, and inspected for Canva's default landscape, gray rectangles or lorem-ipsum text. Nothing goes to the owner until that visual check passes. These are the instructions given to Claude by canva-creator, a skill in the small-business plugin that Anthropic publishes in its knowledge-work-plugins GitHub repository.